Hard-coded throughput numbers sit in a config file at a white-label email-drafting service, copied by hand and now probably stale. The same developer also wants a ceiling on spending and a way to tie usage to each business that resells the product.

Claude Models on Google Cloud (Anthropic managed) covers the three needs in different places:

* **Current limits:** The Rate Limits API is available for reading limits. Calls go to the base URL without the workspace, so his service can fetch the values instead of storing copies.
* **Spending ceiling:** Organization and workspace spend limits are available in the Claude Console.
* **Attribution:** User profiles for end-customer attribution are supported.

The Rate Limits API reads limits on this platform. To ask for higher ones, he clicks **Request higher limits** on the **Rate limits** page in the Claude Console.